**I figured a personal key is the obvious upgrade from the legacy workspace key in my local Claude experiments. Anything better?**

Yes: CLI sign-in. When the code runs on your own computer, switch from the workspace key to signing in with the CLI.

Personal and service account keys are the replacement for a narrower group: code that isn't run on your own computer and isn't a workload with an identity provider. A workload that has an identity provider moves to Workload Identity Federation.

With CLI sign-in, a cURL request to the Claude API takes its credential from the CLI and sends this header:

```
Authorization: Bearer $(ant auth print-credentials --access-token)
```

A personal key still has a place when a tool that only you run specifically asks for a key.